Claude for Foundation Models, the beta Swift package for using Claude through Apple's Foundation Models framework, applies prompt caching automatically. An app writes no caching code to turn it on. The package also exposes no controls for it: the cache TTL (time to live) cannot be set, and the placement of cache breakpoints cannot be chosen. Prompt caching controls are among the features that have no representation in Apple's provider protocol.